**REQUIREMENTS and RELATED COMMANDS in a command's documentation comment**

REQUIREMENTS and RELATED COMMANDS are two headings that the documentation-patterns reference of the plugin-dev command-development skill places in a Claude Code slash command's HTML documentation comment. REQUIREMENTS lists prerequisites: dependencies, permissions and environmental setup. RELATED COMMANDS draws connections to similar commands, complementary commands and alternative approaches. The template fills them in as follows:

```markdown
REQUIREMENTS:
  - Git repository
  - Branch must exist
  - Permissions to read repository

RELATED COMMANDS:
  /other-command - Related functionality
  /another-command - Alternative approach
```